Inside a ski-resort information bot runs a background job that sweeps through open chats and marks any idle one as stale, so that the next request resends the full history. It is the buggiest part of the service.

The job can be deleted. The bot uses message threads, a beta Claude Messages API feature (header `message-threads-2026-08-12`), and threads are best-effort: one may end within the 5 minutes to plan for, or the API may keep it longer, up to 1 hour. A clock on the client can't tell which happened. The simpler design always sends the request with `"thread": {"type": "continue", "previous_message_id": "<previous id>"}`. If it succeeds, the skier gets an answer. If it returns a 404 error with the code `thread_not_found`, the bot replays the full conversation, `system` and `tools` in a create request and continues from the new response `id`.